**Q: Can I give a Workspace a color when I create it via the Claude API? Does "blue" or `#00F` work?**

You can set a color, but neither of those values fits the format. The optional `display_color` parameter of Create Workspace (`POST /v1/organizations/workspaces`, beta organization API) is a hex color code that represents the Workspace in the Anthropic Console. It has a maximum length of 7 characters and must match `^#[0-9A-Fa-f]{6}$`, which means a `#` followed by exactly six hex digits in upper or lower case.

```json
{
  "name": "Staging",
  "display_color": "#0000FF"
}
```

Color names, three-digit shorthand and codes missing the leading `#` all fall outside that pattern.